Two food banks share volunteer-scheduling software but hold unrelated Claude accounts. When one hands a planning chat to the other, requests succeed, yet the reasoning that Claude Sonnet 5.6 produced earlier isn't used.

Under preserved thinking, which determines whether a returned thinking block is usable, blocks from six models work only in the account that produced them or in a linked account:

- Claude Fable 5.2
- Claude Mythos 5.2
- Claude Opus 5.6
- Claude Sonnet 5.6
- Claude Sonnet 5.5
- Claude Haiku 5.5

Sent from any other account, these blocks are dropped by the API and not billed, and the drop doesn't make the request fail. The scheduler should keep sending the full history and can check `input_transformations` in the response for dropped blocks. What counts as "your account" varies by platform, so check it for the platform in use.